**Worked example: making Priya a Claude Ship admin**

Tomás is an Owner of an organization on the Enterprise plan. He wants Priya, whose built-in role is User, to run Claude Ship, the set of agents for GitHub pull requests made up of Code Review, PR Steward (public beta), and Claude Approvals (public beta). The page **Organization settings > Claude Ship** (claude.ai/admin-settings/claude-ship) requires an Owner role or the Claude Ship Admin permission, and on Enterprise an Owner can grant that permission to other members.

1. In **Organization settings > Roles**, Tomás adds a role. Under **Admin permissions** he sets **Claude Ship Admin** to **Can manage**. Under **Capabilities** he leaves on only the features that Priya uses in her own work, then saves.
2. In **Groups**, he adds a group that has the new role and Priya as a member.
3. In **Members**, he changes Priya's role to **Custom**. If the organization's identity provider managed roles, he would make this change there instead.

**Result.** Priya loses her built-in User role, as someone with the Admin role would lose theirs. She can now set up and manage all three agents for all repositories and view their analytics. Code Review's settings are among those she manages, since they moved to the same Claude Ship page.

**What she still can't do.** The Claude Ship Admin permission doesn't let Priya add usage credits or change organization spend limits.